A Foundry resource holds Claude deployments in Microsoft Foundry. When you move between Hosted on Azure and Hosted on Anthropic, you create a new deployment, and it may live in the resource you already use or in a new one. With the existing resource, the endpoint URL and the authentication stay the same. With a new resource, the application's endpoint and credentials must be updated to point to it. In both cases the `model` parameter takes the new deployment name.